A sticker designer plans a weekend sale in her Etsy shop, but she will be at a craft fair when the lower prices should appear. She asks whether the change can be prepared now and take effect while she is away.

It can with `schedule-bulk-edit`, a skill in the Bulk Edit Listings for Etsy plugin in the Claude marketplace. The skill schedules price, tag or attribute changes for many Etsy listings to go live at a chosen day and time. It is designed for a seller who wants a bulk change to happen later or overnight. The designer picks the day and time for her sale prices. If her plans shift, the same skill can show what is planned and cancel it.